Working from a bare terminal on a jump host, a systems administrator needs to rename a trusted identity provider in her Anthropic organization and would rather not write a program for one change.

One curl command to the Claude API's Update Federation Issuer endpoint does it. A federation issuer is a registered external OIDC provider, and it is updated by POSTing a JSON body to a URL ending in its ID:

```bash
curl https://api.anthropic.com/v1/organizations/federation_issuers/$FEDERATION_ISSUER_ID \
    -H 'Content-Type: application/json' \
    -H 'anthropic-version: 2026-10-21' \
    -H "Authorization: Bearer $OAUTH_TOKEN" \
    -d '{"name": "github-actions"}'
```

The `-d` flag is what makes curl send a POST. The bearer token must be an OAuth access token with the `org:admin` scope, from `ant auth login --scope org:admin` or a workload identity federation rule. An Admin API key is not accepted. A successful call returns 200 with the `FederationIssuer` object.